**I assumed that using a third-party provider means Anthropic never receives prompts or responses. True for every provider?**

Not for every one. In a Claude Desktop deployment run through the Enterprise Admin Console, prompts, model responses, and tool inputs and outputs go to your inference provider, and tool calls go to the connectors you configure. Whether Anthropic stores that content depends on the provider:

- **Microsoft Foundry:** Anthropic operates the Claude models and handles conversation data as an independent processor for Microsoft.
- **Claude Platform on AWS:** conversations are sent to Anthropic.
- **Claude Models on Google Cloud (Anthropic managed):** conversations are also sent to Anthropic.

Connectors matter too. The Anthropic-hosted remote Microsoft 365 connector passes its tool inputs and outputs through Anthropic's infrastructure if you configure it.